`renderExistingParticipants()` is the Zoom plugin's example for displaying people who already have video on when a user joins a Zoom Video SDK for Web session. It waits 500 ms for the participant list to populate, loops over `client.getAllUser()`, skips the current user, and attaches video wherever `bVideoOn` is true. It runs after joining and starting one's own video.

```javascript
async function renderExistingParticipants() {
  await new Promise(resolve => setTimeout(resolve, 500));

  const participants = client.getAllUser();
  const currentUserId = client.getCurrentUserInfo().userId;

  for (const participant of participants) {
    if (participant.userId === currentUserId) continue;

    if (participant.bVideoOn) {
      const element = await stream.attachVideo(
        participant.userId,
        VideoQuality.Video_360P
      );
      const container = document.getElementById(`video-${participant.userId}`);
      if (container) {
        container.appendChild(element);
      }
    }
  }
}
```